A scientist who has to decide which element of a project to hold constant can work through four prompts. They ask what can be prototyped rapidly, where nearby people have unusual strength, which work is so enjoyable that it does not feel like work, and where the scientist holds a competitive advantage. These prompts make up Phase 5 of the Parameter Fixation Strategy reference, found in the scientific-problem-selection skill of the bio-research plugin in Anthropic's knowledge-work-plugins GitHub repository.